**Why the logs show a different ID for every order**

The logs of a restaurant menu-translation service show a fresh agent ID each time a menu is uploaded, although the translator's model and instructions never change. The upload handler calls `agents.create` on every request.

In Claude Managed Agents, an agent (the definition of model, system prompt and tools) is persistent, reusable and versioned. It is created once, and the ID that `agents.create` returns is stored and passed to every later `sessions.create`. The create call does not belong in the request path. If the service has to provision its agent from Python code, that call moves into setup.

The handler keeps only the session call:

```python
session = client.beta.sessions.create(
    agent=stored_agent_id,
    environment_id=stored_environment_id,
)
```

Here `stored_agent_id` and `stored_environment_id` are values saved during setup, so every upload references the same translator.